**Q: What's the "ambient agent" at Rakuten?**

It is a project by Kenta Naruse, a Machine Learning Engineer at Rakuten, which Anthropic's Rakuten case study described as under construction rather than finished. The "ambient agent" Naruse was building breaks complex tasks into 24 parallel Claude Code sessions. Each session handles different aspects of updating Rakuten's massive monorepo, its single large code repository.

According to the case study, this project would typically take over a month to complete manually. It is presented as one of the more ambitious projects inspired by Rakuten's earlier success with Claude Code.